**Q: Trigger phrases for the teaser skill in the Investment Banking plugin?**

The teaser skill in the Investment Banking plugin (Anthropic's anthropics/financial-services repository on GitHub) names five triggers in its description: "teaser", "blind teaser", "anonymous profile", "one-pager for process", and "draft teaser for sell-side". Each points to the same job, which is drafting an anonymous one-page summary of a company being sold, written so that potential buyers can show interest before signing an NDA (non-disclosure agreement). A banker doesn't have to use the word "teaser" itself, since "anonymous profile" and "one-pager for process" are also on the list.